**Q: Claude Ultra renews Friday. Latest I can cancel without paying again?**

Cancel at least 24 hours before the billing date. For a Friday renewal, that means a full day ahead, so don't leave it until Friday itself. The 24-hour margin applies to Claude Pro, Max, and Ultra subscriptions alike, whether you signed up on the web, Claude Desktop, Claude for iOS, or Claude for Android. Cancelling earlier in the week costs you no access, since the cancellation only takes effect at the end of the current billing period and Ultra stays usable until then. Use the cancellation steps for the platform where you subscribed.